**Q: If I break Claude usage out by team, can I feed the team ID back in as a filter? And what's the row with no team?**

You can reuse it directly. With `rbac_group_id` in `group_by[]`, the legacy `GET /v1/organizations/analytics/user_usage_report` endpoint fills the `rbac_group_id` field, which identifies the RBAC group (team) and is not populated otherwise. It uses the tagged `rbac_group_...` spelling, the same one the activity resources use, so a team has one ID across resources and the value round-trips as an `rbac_group_ids[]` filter.

A null `rbac_group_id` in grouped results is the single unassigned row. It covers users who were in no group on that UTC day. The endpoint is for Claude Enterprise organizations and needs an API key with the `read:analytics` scope.